The beta organization Plugins API on the Claude platform has four endpoints for Plugin versions, and every one of them sits under the path `/v1/organizations/plugins/{plugin_id}/versions`. Create Plugin Version uploads the files of a new version. List Plugin Versions returns a Plugin's versions with the newest first. Get Plugin Version retrieves a single version. Download Plugin Version Archive returns one version's `.zip` archive. The create endpoint uses `POST`, and the other three use `GET`.

```
POST /v1/organizations/plugins/{plugin_id}/versions
GET  /v1/organizations/plugins/{plugin_id}/versions
GET  /v1/organizations/plugins/{plugin_id}/versions/{version}
GET  /v1/organizations/plugins/{plugin_id}/versions/{version}/content
```